**Does the self-hosted Agent Proxy ask Anthropic before sending my request out, or after?**

Before. When a Claude Code session sends a request over HTTP or HTTPS through the self-hosted Agent Proxy, which runs in your network, the proxy first sends Anthropic a check. A check is a description of the request, and the proxy sends it before it forwards anything to the destination. The proxy decrypts HTTPS connections, and it does that on any port. Connections to the Anthropic API are the exception to keep in mind, since they can work differently: the proxy can forward those requests without a separate check, and one check can cover a session's API connections.